**Q: My task list is full of nicknames and acronyms. How does the productivity plugin's `update` skill work out which ones it doesn't understand?**

The skill, from anthropics/knowledge-work-plugins, tells Claude to try decoding every entity in each task (people, projects, acronyms, tools and links) and to track what is fully decoded versus what has gaps. Its example task is "Send PSR to Todd re: Phoenix blockers". PSR resolves to Pipeline Status Report from the glossary, Todd resolves to Todd Martinez in people/, and Phoenix is not in memory. Claude is then to present the unknown terms grouped as questions, such as "What's Phoenix?", and add your answers to the appropriate memory files: people/, projects/ or glossary.md.